Why would an agent wait longer for Claude's first token as its conversation grows? In a plain Messages API call, the complete conversation is uploaded on every turn, and the API validates and tokenizes all of it each time. Confining most of that effort to the newest turn gives smaller requests and a time to first token that holds lower and steadier. Message threads, a beta feature that keeps the conversation on the server for a short period, do this, and they help most in long agent loops.